Lena's download job builds each results path by gluing strings together: bucket name, job ID, a slash. Some paths end up with two slashes and some with none, so she wants a dependable value to read.

The session object returned by Managed Agents on Amazon Bedrock (beta) has one. For an `s3_mount` resource, which is an S3 folder mounted into the session's sandbox, the returned `s3_uri` has the `{session_id}` template filled in and exactly one trailing `/`.

A Create Session request (`POST /anthropic/v1/sessions`) that sends this:

```json
"s3_uri": "s3://acme-agents/outputs/{session_id}/"
```

gets this back for the session `sesn_011CZkZAtmR3yMPDzynEDxu7`:

```json
"s3_uri": "s3://acme-agents/outputs/sesn_011CZkZAtmR3yMPDzynEDxu7/"
```

Lena can find the entry with `"type": "s3_mount"` in the response's `resources` array, store its `s3_uri`, and append file names directly, since the single closing slash is always there.